Claude Code's PowerShell tool lets Claude run PowerShell commands natively. On Windows, Claude Code looks for `pwsh.exe` (PowerShell 7+) and falls back to `powershell.exe` (PowerShell 5.1). When the tool uses PowerShell 5.1, the redirection operators `>` and `>>` write their files in UTF-8. A command like this one, run through the tool on PowerShell 5.1, produces a UTF-8 file:

```powershell
git diff > changes.txt
```

The PowerShell tool is in preview.